An approval that needs repeated follow-up until it lands, a project that needs a standing status digest, and a finished Slack discussion that should become a decision doc, a customer reply, or filed tickets are all tasks Claude can take on. A person can also keep a channel of their own for asking Claude scratch questions, getting digests of unfollowed channels, and following up on things they said they would do. Each of these is a common use of Claude Tag, which requires a Team or Enterprise plan.